Lena's team starts Claude Code through a shared launcher script that always passes `--plugin-dir` pointing at an in-house plugin. She doesn't want that plugin in her sessions, since it replaces a marketplace plugin of the same name that she relies on, and she has been keeping a private edited copy of the script.

She can drop the edited script and use a setting. A plugin loaded with `--plugin-dir` is session-only, and Claude Code turns it off when its id is set to `false` under `enabledPlugins` in any settings file. This works even when a parent process passes the flag for her. If the plugin's manifest name were `hello-plugin`, the entry would be:

```json
"enabledPlugins": {"hello-plugin@inline": false}
```

With the entry in place, the session-only plugin no longer shadows anything, and her marketplace copy loads.